**Our "Support tools" Bundle sits in six channels. Do I loop over them to update its instructions?**

No loop is needed. A Claude Tag Bundle, the named set of access that you attach to Slack channels or workspaces, has a single instruction text. All six channels share it, and so does any workspace where the Bundle is attached, so one update on the Bundle covers them all for sessions that start afterward.

That text is kept apart from the instructions that belong to a channel or workspace itself. When only one of the six channels needs particular guidance, change that channel's Claude Tag settings instead. The Claude Tag API is in beta and is available to Claude Enterprise organizations only.